**Q: Claude Desktop on 3P shows both "GCP project ID" and "Google Cloud project ID". Aren't those the same setting listed twice?**

They are two different keys. In Claude Desktop on 3P (third-party), "Google Cloud project ID" is the app name for `inferenceAnthropicGoogleCloudProjectId`, while "GCP project ID" belongs to `inferenceVertexProjectId`, one of the Vertex AI keys.

The first has a sibling with the same prefix, `inferenceAnthropicGoogleCloudWorkspaceId`, which the app labels Claude workspace ID. Both `inferenceAnthropicGoogleCloud*` keys stand apart from the `inferenceVertex*` family, so go by the key name when you write a configuration, since the labels are easy to mix up. The two keys are in the Connection category and have the Admin Console badge, which marks them as also working with that kind of deployment.